A leadership channel at Anders's brewery has become a place for open discussion, and the group agrees that Claude should speak only when called on. Anders has already tried more specific guidance, which is the first remedy for a noisy channel, and now wants the unprompted replies gone.

In Claude Tag he sends this in the channel:

```
@Claude only respond when someone @-mentions you.
```

The message changes the channel's Respond automatically setting, and Claude confirms the change. It applies to everyone in the channel, not just to Anders. The same setting also lives in the channel's settings, so it can be turned off or on from there.

One exception applies. Where an organization has limited who can change a channel's settings, Anders needs to ask whoever manages Claude Tag for that channel.